**Resuming a paused Agent SDK session without a new message**

Viktor's support app uses the Claude Agent SDK. His `PreToolUse` callback hook returned `"defer"`, which paused Claude at a tool call. A user has now answered, and Viktor has no new message to send.

He calls `query()` with the session ID, the same hooks and `canUseTool` callback, and an empty async generator as the prompt. This requires TypeScript SDK v0.3.339 or later, or Python SDK v0.2.191 or later.

```typescript
import { query } from "@anthropic-ai/claude-agent-sdk";

async function* noPrompt() {}

for await (const message of query({
  prompt: noPrompt(),
  options: { resume: sessionId, hooks, canUseTool }
})) {
  console.log(message);
}
```

The Python version follows the same pattern:

```python
from claude_agent_sdk import ClaudeAgentOptions, query


async def no_prompt():
    return
    yield  # Makes this function an async generator


async def resume_deferred_call(session_id, hooks, can_use_tool):
    options = ClaudeAgentOptions(
        resume=session_id, hooks=hooks, can_use_tool=can_use_tool
    )
    async for message in query(prompt=no_prompt(), options=options):
        print(message)
```